**Q: I pasted our Amplitude keys into Claude Tag and assumed that was the whole setup. A colleague says I also need a plugin. Is that right?**

Your colleague is correct. On the API key route (**Paste an API key**), the Claude Tag Amplitude connector gives Claude a credential for Amplitude's Dashboard REST API, through which it runs analytics queries such as event segmentation, funnels and retention. Pair that connector with a plugin that covers Amplitude, so Claude knows how to call the REST API. You add the plugin on the **Skills and plugins** tab of the Claude Tag admin settings.

This route works whether Amplitude hosts your data in its US or its EU data center.